**Q: I saw there's a job-post-builder skill in Anthropic's Small Business plugin. What does it actually produce?**

The skill's reference worked example, in the GitHub repository anthropics/knowledge-work-plugins, shows the expected output using a made-up hire: a Senior Product Manager for a payments team. The result is a hiring packet of three Word documents:

- `Senior-PM-Job-Post.docx`, the job post.
- `Senior-PM-Interview-Guide.docx`, the guide for interviewers.
- `Senior-PM-Offer-Letter.docx`, the offer letter.

The plugin's README warns that it assists with small business workflows but does not provide financial, tax, legal, or HR advice, and that all outputs should be reviewed by the owner and, where appropriate, a qualified professional before use.